**Archive and delete requests against a session with an open run**

Archive and delete requests for a Claude Managed Agents (beta) session have no fixed outcome while a workflow run, the execution of a multi-agent program the agent wrote, is open. They might succeed. They might also return 400 regardless of the session's status, and `error.details.error_code` can then be `"workflow_run_open"`. The recommended path is to have the agent stop its runs, or to wait for each one to end, and to send the request once the session is `idle`. A paused run ends on its own only when its lifetime passes.